A developer who wants one course that goes from a first Claude API request to agents can find it on Claude Academy (academy.claude.com). The material opens with API access, prompt evaluation and prompt engineering, then continues through tool use, RAG (Retrieval Augmented Generation) and agentic search, Claude's features and the Model Context Protocol. Sections on Anthropic apps (Claude Code and computer use) and on agents and workflows come next, and a final assessment closes it. The course's title is "Building with the Claude API".